The parallelization workflow, in which specialized requests to Claude run simultaneously and a final step aggregates their results, is especially useful in two cases. The first is when each sub-task benefits from specialized prompting. The second is when an application needs thorough coverage of different possibilities without overwhelming Claude with too much complexity at once.